**Our tools follow a naming scheme like `get_user_data` and `get_weather_data`. Can one search pull up the whole family?**

It can with the regex variant of the Claude API's tool search tool, `tool_search_tool_regex_20251119`, where Claude 4.5 and later models search with Python `re.search()` patterns. The wildcard pattern `"get_.*_data"` matches both of the tools you named.

Two other pattern shapes are common. A bare word such as `"weather"` hits tool names and descriptions containing that word. An alternation such as `"database.*query|query.*database"` matches whichever order the two words appear in. All of these are case-insensitive and limited to 200 characters. One search returns up to 5 tools by default, so a larger family comes back whole only if Claude raises the `limit` in its search input.